**I've got a new `anthropic_access` event from the Activity Feed. How can I prove it's the same one Anthropic committed to the log?**

Use an inclusion proof from the Access Transparency transparency log (beta). First rebuild the event's leaf entry, a version byte followed by canonical JSON, under each leaf version whose fields include every optional field the event has as a string. An event with no optional fields is rebuilt under every version. Hash each entry as `SHA-256(0x00 || entry)`.

Then fetch the inclusion proof through the Compliance API. From each leaf hash, walk the audit path at the event's index up to the root hash of the signed checkpoint. One match with the root is enough for the event to verify. No match means the event you were served differs from the one the log committed.